**Q: I assume the ai-governance-legal setup pulls from my earlier Claude chats and my personal CLAUDE.md to save time. Does it?**

It is designed not to. The cold-start-interview skill of the ai-governance-legal plugin, in Anthropic's claude-for-legal repository, builds a fresh professional profile from only two inputs: your typed answers and the documents you explicitly share. It tells Claude not to read your personal Claude history, unrelated conversations, prior sessions, user memory or the CLAUDE.md in your home directory, and not to fill gaps from ambient context. Something relevant may still surface in the current conversation, such as a company name you mentioned earlier. In that case the skill says to ask before using it, and nothing personal goes into the practice profile unless you type it or approve it.